`OTEL_LOGS_EXPORTER` is read by self-hosted Claude Managed Agents 0.20.0 and ignored by 0.18.0. Valid values are `otlp`, `console`, and `none`, and the 0.20.0 server doesn't start with anything else. Choosing `otlp` sends the server log to your OpenTelemetry collector, and lines in that log can identify people. Unless you want to export the server log, unset the variable.